"No stated reference on file" is the phrase Claude is directed to use when a drift, risk or concentration figure has nothing to be measured against, since showing the figure bare or making up a reference is not allowed. The phrase applies only after three candidates have been tried in order: the IPS (investment policy statement) band, the assigned model's risk profile, and a tolerance the household itself stated, as captured in meeting notes by the CRM or meeting-intelligence tool. This ordering belongs to the portfolio-rebalance-review skill of Anthropic's Claude for Financial Advisors plugin.